An internal developer portal at a sports-statistics company shows a card for every service, with a field for the terms that the software comes under. The card for the match-summary agent's server is empty. A developer is tempted to guess a common open-source license name.

The field has a definite answer. The company runs self-hosted Claude Managed Agents, where the server (`cma-server`) serves the API, runs the agent loop, and stores agents, sessions and session history on the company's own infrastructure. That server software is licensed under the "Software License Agreement: Claude Managed Agents Server".

The agreement's text is at https://www.anthropic.com/legal/self-hosted-managed-agents-license. The developer enters the exact title in the card and adds the address as its link, so that anyone who opens the card can read the terms themselves.